**Before I try Outcomes, is there a real run I can look at? How many rounds did it need, and how long did it take?**

The Claude Cookbook guide on Outcomes, published May 3, 2026, shows one. Outcomes is the Claude Managed Agents beta feature in which a grader agent checks a writer agent's work against a rubric until it passes or the loop otherwise ends. The writer produced a cited research brief on EV fast-charging economics, with `max_iterations` set to 5. The first grading pass found 5 of 7 coverage items met, the second found 6 of 7, and the third found 7 of 7 with 6 of 6 citations verified. The run ended as `satisfied` after three passes in 12m 56s. Those figures describe a single run, and your own results will likely differ.